**GitLab's Claude for Work pilot: productivity**

GitLab, the DevSecOps software company, incorporated Claude into key workflows during an initial pilot program with Claude for Work, the Claude Enterprise plan. Anthropic's GitLab case study reports that the company saw productivity gains of 25–50% across teams during that pilot. The case study gives the result as a range, from 25% at the low end to 50% at the high end.